For the third morning in a row, Leila, a business development rep at a freight brokerage, makes the same correction to a drafted email and throws out the same weak conversation opener. She would like to stop repeating herself. Anthropic business development rep John Albert, in his August 7, 2026 article on how Anthropic's business development team uses Claude, advises writing feedback back into the skills, the workflows a team sets up in Claude. When a rep dismisses a hook or corrects a draft, he says, the rep should have Claude record the reason in the skill so it doesn't make the same mistake again. His team's Salesforce skill works this way: when Albert edits or rejects a proposed update, Claude records the reason why.